`code_execution`, the code execution tool for the Claude Messages API (`/v1/messages`), falls outside both special data arrangements. It is not eligible for zero data retention (ZDR), neither Legacy ZDR nor the beta Enterprise Frontier Safeguards arrangement (EFS ZDR), and it is not eligible for HIPAA readiness. The tool runs code in containers, and Anthropic retains that container data for up to 30 days. Because it is not HIPAA eligible, protected health information (PHI) must not be sent through it.